Rafael is writing a script that registers every account in his company's database so its Claude requests can be attributed. The database mixes paying customers of the company's translation product with staff accounts used by his own colleagues in support and QA. He is about to loop over all of them.

The script creates user profiles, which are opaque identifiers that a platform assigns to its end customers and sends with each request made for them. Staff accounts should be filtered out first. Profiles are for end customers, and a platform shouldn't create them for its own employees. The company's own usage of Claude doesn't need a user profile, so Rafael limits the loop to paying customers.